**`/mcp` and `/v1/models` improvements in Claude Code 2.1.323**

`/mcp` in Claude Code 2.1.323 shows how many of an MCP server's tools were left out because the API would reject their input schema, and it explains why. The Claude apps gateway's `/v1/models` was improved in the same version. It now states `max_input_tokens`, but only for models whose context window is certain on every upstream.